**Task-tracking tools missing in a Claude Code session**

If TodoWrite, TaskCreate, TaskGet, TaskUpdate and TaskList are absent from a Claude Code session, the model may be the reason. On September 10, 2026, release 2.1.268 limited these task-tracking tools to four groups of models: Haiku 4.5, Sonnet 4.0–4.6, Opus 4.0–4.7 and Claude 3.x. A person working with a model outside that list could enable the tools by setting the following:

```
CLAUDE_CODE_ENABLE_TODO_TOOLS=1
```